**Pre-downscaling vision inputs for the Claude API**

Pre-downscaling means reducing an image or PDF to the resolution a task needs before it goes into a Claude API request. It lowers input-token spend because vision inputs are tokenized by pixel area. A safe default size is 1280×720, which caps an image near 1,200 tokens. That figure rests on the current formula of roughly one token per 28×28 patch, so confirm it in the Vision documentation. The target is whatever detail the task requires, and 1280×720 is the starting point.